**Once I've answered all the questions in the ip-legal add flow, what happens to the new asset?**

Up to three steps follow the capture in `/ip-legal:portfolio --add`, part of the portfolio skill in Anthropic's claude-for-legal repository. Claude is told to compute the asset's next deadlines using the skill's rules. If the rules for that jurisdiction aren't built in, Claude walks you through the `custom_rules` capture flow, which collects the maintenance rules from you. Claude then appends the asset to the `assets:` list in `portfolio.yaml`, the register kept at this path:

```
~/.claude/plugins/config/claude-for-legal/ip-legal/portfolio.yaml
```